**New to AI interviewing here. What jobs does Claude actually handle inside micro1's platform?**

According to Anthropic's case study, micro1's recruiting platform uses Claude for five things. It evaluates technical skills through dynamic conversations with candidates. It provides assessments described as consistent and unbiased. It creates anxiety-free interview experiences. It generates comprehensive interview reports. And it enables 24/7 candidate evaluation across time zones. Together these cover both the conversation with the candidate and the written report that comes out of it.